**The claude.ai form for an unmatched MCP server**

A form asking you to add a connector appears on claude.ai when Claude Code found no verified Anthropic Directory listing for the server's address. Two steps follow: add the connector, then connect it. Before adding, confirm that the name and address on the form are right and that the server is one you trust. Pro, Max, and Ultra users reach this form through `claude mcp add --web` (v2.1.330 or later), the command that puts a remote MCP server on a claude.ai account; Team and Enterprise plans are handled differently.